A physical therapist helping design a trial of a knee brace has brainstormed a dozen things to measure, in no particular order. He is not sure which of them count as results of the study.

The FDA clinical protocol template (`FDA-Clinical-Protocol-Template.md`) in the clinical-trial-protocol skill of Anthropic's anthropics/healthcare repository gives him the definition: "A study endpoint is a specific measurement or observation to assess the effect of the study variable (study intervention)." The study intervention is the drug, biologic or device under study, here the brace.

Two conditions come with that definition. Endpoints should be prioritized, and they should correspond to the study objectives and the hypotheses being tested. He checks each idea for whether it measures the brace's effect and matches an objective and hypothesis, then ranks the ones that do, using the template's primary and secondary categories.